A single missing slash can be the reason a connector on a Claude Enterprise MCP tunnel gets redirected. Say the connector URL ends in `/mcp` while the MCP server sends requests on to `/mcp/`. The fix is to write the final path, trailing slash included, into the connector URL. The same fix covers any server answer of 301, 302, 307, or 308, which the proxy passes back unchanged and notes in a `request completed` log line.